**We run Claude on AWS and on Google Cloud. Is Access Transparency triggered by the same actions everywhere, and is it organization-wide?**

Access Transparency, the record of Anthropic personnel access to covered data, turns on per workspace, and the triggers differ slightly by platform.

On Claude Platform on AWS there are two: turning on Enterprise Frontier Safeguards (EFS, in beta) for the workspace, or attaching a customer-managed key to it.

On Claude Platform and on Claude Models on Google Cloud (Anthropic managed), those two apply along with a third: turning off Anthropic Human Review for that workspace.

Whichever action starts it, Access Transparency can't be turned off afterward. Separate rules apply in an organization that carries customers' traffic for a company offering EFS to its customers.